**Q: I assumed `schema_for_output` in `rmcp` was for reading the inputs of a tool call. Is that wrong?**

Yes, it concerns results. In `rmcp`, the Rust SDK for the Model Context Protocol (MCP), `schema_for_output` builds the JSON Schema that a tool advertises for what it returns. The arguments a client sends are handled by `Parameters`, which unwraps them. You import `schema_for_output` from the `handler::server::tool` module:

```rust
use rmcp::handler::server::tool::schema_for_output;
```

In the MCP weather tutorial, which uses `rmcp` 3.4, each tool returns structured content next to its text. The types describing that content, such as `Alert` and `Forecast`, derive `JsonSchema`, which lets the server advertise their shape as the tool's output schema, and their doc comments become property descriptions in it.